**We label documents in Purview. Can Claude be told to keep its hands off certain labels, and who does that cover?**

Yes, on Claude Enterprise plans. An Owner or Primary Owner connects a Microsoft Entra tenant and picks which Microsoft Purview sensitivity labels to block. From then on, the Microsoft 365 connector checks SharePoint and OneDrive files, email, and email attachments before handing Claude the content.

The block covers everyone who connects with a work or school account from that tenant. People who connect from another tenant, or with a personal account, aren't covered. Some content isn't checked at all, including Teams messages, calendar events, and file types other than Office, PDF, and MP4.